`phase_started_id` is a field of `workflow_run.phase_ended` in Claude Managed Agents (beta), spelled `phaseStartedId` in Java, `phaseStartedID` in PHP and `PhaseStartedID` in C# and Go. That event says a workflow run left a phase, while `workflow_run.phase_started` says it entered one. Both carry `workflow_run_id` for the run and `workflow_run_phase_id` for the phase (Java: `workflowRunPhaseId`; PHP: `workflowRunPhaseID`; C#, Go: `WorkflowRunPhaseID`). They arrive on sessions whose agent has dynamic workflows turned on.